**Q: Which Claude Code version do I need for the Blast Radius mod?**

You need Claude Code 2.1.287 or later, where mods load by default. A mod is a plugin with a hooks module that can change what Claude Code does and draw its own UI. Blast Radius, from the anthropics/claude-code-playground repository, is the one that holds a risky shell command and shows what it would change before it runs.

The README mentions two other version numbers, and neither is the requirement. It says the mod was built and tested on 2.1.280, and that `claude plugin validate` passes on 2.1.285. The stated minimum for running it is still 2.1.287.